`/phone/sms/sessions` is the root of account-level SMS reading in the Zoom Phone API, which organizes SMS by session. The Phone reference in the partner-built Zoom plugin lists four `GET` operations at or below this path. They return the account's sessions, the details of one session, one message by its message ID, and an SMS sync by session ID.

```
GET /phone/sms/sessions                                    accountSmsSession
GET /phone/sms/sessions/{sessionId}                        smsSessionDetails
GET /phone/sms/sessions/{sessionId}/messages/{messageId}   smsByMessageId
GET /phone/sms/sessions/{sessionId}/sync                   smsSessionSync
```